**Request hook in a browser toolset driver**

A request hook is the function that a browser automation library, such as Playwright, calls before each request. In the beta browser toolset of Anthropic's Python and TypeScript SDKs, the driver is the code you supply to operate the browser for Claude, and a driver with request interception can check requests in this hook. Have the hook call the function that your URL policy already uses to judge `navigate` URLs, for example a URL-checking helper named `is_allowed` in Python or `isAllowed` in TypeScript. The rules then exist in one place.